**Asked Claude Fable 5.1 for a lengthy design report at `max` effort. It took ages, then cut off. Why?**

At the two highest effort levels, `xhigh` and `max`, Claude Fable 5.1 can think for longer before it begins writing a long deliverable. That extra thinking explains both symptoms: the response takes more time to arrive, and a lengthy report can run into the `max_tokens` limit before it is finished. When you request long outputs at these levels, leave room for them in `max_tokens` and expect a longer wait. Effort is also the main control over latency and cost on this model, so check on your evals whether the default, `high`, produces a report that meets your bar.